**Our org was marked as not handling PHI when we set up Enterprise Frontier Safeguards. Can an admin clear that?**

Your own admins can't. The no-PHI record is what Anthropic keeps after you confirm in the Verification Portal that an organization doesn't process protected health information (PHI), and only Anthropic support can remove it. You can reach support through https://support.claude.com/en/articles/9015913-how-to-get-support.

Consider the consequences before you ask. Removing the record can end the organization's access to Enterprise Frontier Safeguards (in beta) on Claude Platform, and it can cause the organization's API requests to fail. Applications that send requests through that organization could be affected.